**What should I do first if I want to fine-tune Claude on legal summarization?**

*Total beginner here. My team wants a fine-tuned Claude for contract summaries, and I have no idea what to gather. Where does this begin?*

Begin by finding the errors. Fine-tuning means training Claude on a custom dataset, and the first step is collecting instances where its summaries weren't good enough. Examples of what to look for include a summary that leaves out a critical legal detail, one that misunderstands the context, and one that uses inappropriate legal terminology. Those problem cases become the raw material for the next step, where you compile them into a dataset with corrected summaries. Keep in mind that fine-tuning Claude is currently offered only through Amazon Bedrock.